A platform engineer at a logistics firm keeps her team's Anthropic setup in Terraform and wants to read, as code, the link between one of her organization's Bundles and a place in Slack. The Anthropic Terraform provider (`anthropics/anthropic`, in public beta) has a data source for this, `anthropic_beta_claude_tag_bundle_target`. It represents one Bundle attached to one Slack channel or one Slack workspace. That single pairing is called a Bundle Target, so each data block describes exactly one attachment.

```hcl
data "anthropic_beta_claude_tag_bundle_target" "dispatch" {
  bundle_id = "capp_..."
  target_id = "btgt_..."
}
```

Slack channels and Slack workspaces are the two kinds of target described now. The provider's documentation adds that "More types of target can be added," so she writes her configuration without assuming the list will stay at two.